Noor is porting a frontend component by component, and each request to Claude Code needs three values: the component, the old language and the new one. A skill can pick out each value by position with `$ARGUMENTS[N]`, counting from zero:

```yaml
---
name: migrate-component
description: Migrate a component from one language to another
---

Migrate the $ARGUMENTS[0] component from $ARGUMENTS[1] to $ARGUMENTS[2].
Preserve all existing behavior and tests.
```

Running `/migrate-component SearchBar JavaScript TypeScript` puts `SearchBar` in `$ARGUMENTS[0]`, `JavaScript` in `$ARGUMENTS[1]` and `TypeScript` in `$ARGUMENTS[2]`.

The shorthand `$N` does the same job, so Noor could write the line as `Migrate the $0 component from $1 to $2.` An indexed placeholder with no argument at its position stays as literal text, so she should supply all three values.